A publisher retired its "imprint" label last quarter. Now Owen, who maintains the sync job for the company's Claude projects, finds that changing one project's imprint to a different name is rejected, and he wants to know what he is still allowed to do.

The rejection is the Claude API's beta project tag error `tag_key_archived`, returned with HTTP status 400. It means the tag key, the label that projects carry a value for, is archived. Two limits follow. Values cannot be added to the key, and a project's value for that key can only be removed or sent back unchanged.

Owen's job therefore has two valid moves for that project: drop the imprint value, or resend exactly the value the project already has. The error's `details` object is `BetaTagKeyArchivedErrorDetails`, which carries `error_code: "tag_key_archived"`.